**Q: I saw Claude Code redirect to `http://localhost:3118/callback` while signing in to my MCP server, so I allowlisted that exact URL. Is 3118 the port it always uses?**

It isn't. Port 3118 is only an example of what one session might use. Claude Code is a native OAuth client, and it uses an RFC 8252 loopback redirect, meaning the sign-in returns to an address on the user's own machine. The port is ephemeral and varies per session, so an allowlist entry pinned to one port number won't match a session that uses another.

Configure the authorization server for your remote MCP server to accept the loopback redirect on any port. Ignore the port when matching both `http://localhost/callback` and `http://127.0.0.1/callback`, which are the two forms Claude Code declares.